**Can the safety data from Enterprise Frontier Safeguards live in our own cloud account?**

*I'm new to Claude Platform, and a colleague mentioned that Enterprise Frontier Safeguards produces some kind of safety data. Is there an option to have it land in storage that we own?*

Yes. The feature is called customer-owned storage, and it is part of Enterprise Frontier Safeguards (EFS), which is in beta. It keeps a workspace's Sealed Safety Data in a bucket that sits in your own cloud account, for example an Amazon S3 bucket. You create the bucket yourself, connect it in the Claude Console, and then confirm that the Sealed Safety Data arrives in it. Your organization needs access to EFS before it can use the feature.